**Q: How can I restrict which hosts my agent's environment talks to?**

I'm using Managed Agents from Rust and the agent only needs a couple of hosts. Is that a setting on the agent?

**A:** It's set on the environment, through limited networking. In the Anthropic Rust SDK (beta Managed Agents methods), create a `BetaLimitedNetworkParams` and hand it to the cloud config's `.networking(...)` method:

```rust
use anthropic::types::beta::environments::{
    BetaCloudConfigParams, BetaLimitedNetworkParams, EnvironmentCreateParams,
};

let network = BetaLimitedNetworkParams::new();
let params = EnvironmentCreateParams::new("my-dev-env")
    .config(BetaCloudConfigParams::new().networking(network));
```

As written, no hosts are listed. To name the ones your agent needs, call `.allowed_hosts([...])` on the `BetaLimitedNetworkParams` value with those hosts in the brackets. Then create the environment with `client.beta().environments().create(params)`.